A freelance developer named Tomasz is writing a program that feeds recipe data to an AI application through the Model Context Protocol (MCP). So far he has relied on print statements and a throwaway script, and he wonders whether the MCP project supplies any tooling for this work.

It does. MCP includes a group of projects called MCP development tools, meant for developing both MCP servers and MCP clients, and the MCP Inspector is one of them. Tomasz's recipe program is an MCP server, a program that provides context, so it falls within their purpose. An MCP client, the component that holds a connection to a server and obtains context from it, is covered as well. Tomasz can get the MCP Inspector from its repository at github.com/modelcontextprotocol/inspector.